**Reinstall the chart or fix the stored versions?**

Choosing between these repairs depends on which Agent Sandbox APIs the cluster lists. The question comes up when self-hosted Claude Managed Agents runs on a GKE cluster that got to 1.37.2-gke.1325000 ahead of a completed move to `v1beta1`. Seeing only `v1beta1` sends environments still on `v1alpha1` to a sandbox chart reinstall, while the other environments get the move's step 6, the owner-reference update. Seeing both versions sends you to the stored-versions fix. A migration check follows whichever path you took. The list itself comes from this command:

```bash
kubectl api-versions | grep agents.x-k8s.io
```